**Q: Surely every ID I need for a federated MCP tunnel deployment is on the tunnel's own page?**

Only two of the four are. The tunnel ID (`tnl_...`) and tunnel domain are on the detail page in the Claude Console. Deploying with programmatic access, where the stack authenticates through Workload Identity Federation, takes two more values found elsewhere:

- **Federation rule ID** (`fdrl_...`) of the rule you selected. Rules are org-level and not stored on the tunnel, so look on the **Rules** tab of the Workload identity page (`platform.claude.com/keys/workload-identity?tab=rules`).
- **Organization ID**, a UUID shown on the Organization page (`platform.claude.com/settings/organization`).

MCP tunnels on Claude Platform are in research preview.